# Troubleshooting the claude-api skill

The `claude-api` skill gives Claude reference material for the Messages API and Claude Managed Agents (beta), and its `/claude-api migrate` subcommand moves code to a newer Claude model. Several behaviors that look surprising are intended.

**Claude asks which language I mean.** Detection relies on project files such as `go.mod` (Go), `requirements.txt` (Python) and `tsconfig.json` (TypeScript). When a project uses more than one language, Claude asks you which applies. Name the one you are working in.

**My Rust project receives HTTP examples.** Rust is an unsupported language, as are Swift and C++. For these the skill offers cURL and raw HTTP examples.

**The migration asked a question and edited nothing.** Your prompt probably named the target model alone. With an unclear scope, the skill checks first whether to cover the entire working directory, one subdirectory, or a list of files. It asks identically for Managed Agents code and Messages API code.

**My Amazon Bedrock model IDs still begin with `anthropic.` after migrating.** The migration detects the cloud platform and keeps platform-specific ID formats, and that prefix is one of them. It also skips changes for features unavailable on partner-operated platforms, which can explain an edit you expected and didn't see.

**I can't recall the plugin install commands for Claude Code.** Run these in order:

```text
/plugin marketplace add anthropics/skills
/plugin install claude-api@anthropic-agent-skills
```

Alternatively, tell Claude Code "Install the claude-api plugin from the anthropics/skills plugin marketplace".